**Fallbacks configured, structured outputs on, still got a refusal**

*My Claude API request passed validation with a schema and the server-side fallback beta, so why was no fallback attempted? I wasn't streaming.*

Acceptance doesn't guarantee a fallback. With structured outputs or strict tool use, when the requested model or a fallback model is later than Claude 5.5, two cases can return the refusal with no further attempt, streaming or not:

1. The refusal followed output that didn't match your schema.
2. The requested model accepts the schema, but the API can't enforce it on the fallback model.

The second case arises, for example, when the schema has a keyword that isn't part of JSON Schema, or the request exceeds the fallback model's schema limits. Those limits are stricter on Claude 5.5 and earlier models. The API doesn't reject such requests up front.